The toolset that `make_options` returns in `merchant_agent_sdk` (the Claude Agent SDK runtime of the merchant agent in anthropics/commerce-agents) keeps three things: the session's provenance state, the marks recording which changes the host approved, and a `MemoryStore` held in memory. A host that has durable memory constructs the toolset itself and then assembles the options following the pattern in `agent.py`.

```python
MerchantToolset(memory_store=...)
```